**A `400` on a per-project report from a parent organization's key**

One organization without access to project tags is enough to fail a per-project usage or cost request sent with a parent organization's key, the key that reports across child organizations. In the beta project reports of Claude Platform's Usage and Cost Analytics API (`analytics-usage-cost-2026-08-24`), that `400` error applies to both forms:

```
group_by[]=claude_project_id
claude_project_ids[]=claude_proj_...
```

The fix is to narrow the request to organizations that do have access. Name them in `organization_ids`, written `organization_ids[]` in curl, `organizationIds` in Java, `organizationIDs` in PHP, `OrganizationIds` in C# and `OrganizationIDs` in Go.